A software vendor's marketing operations lead wants an internal tool that schedules product demos on Zoom, looks one up, changes its details and removes it when it is cancelled. The developer building the tool asks which permissions those four operations call for.

The Zoom plugin in Anthropic's knowledge-work-plugins repository answers this in its reference to granular scopes, the OAuth permission strings listed for each Zoom API endpoint. According to that reference, the four core webinar endpoints share the resource name `webinar` and differ in the action:

```
Create a webinar    webinar:write:webinar
Get a webinar       webinar:read:webinar
Update a webinar    webinar:update:webinar
Delete a webinar    webinar:delete:webinar
```

Creation uses the action `write`, while editing uses `update`. Each of the four is also listed with `:admin` and `:master` variants, such as `webinar:delete:webinar:admin` and `webinar:delete:webinar:master`.